**Q: Claude Code, OTLP over gRPC, mTLS. Which env vars? And can metrics use a separate cert?**

With the protocol set to `grpc`, give Claude Code's OTLP exporter its client credentials through `OTEL_EXPORTER_OTLP_CLIENT_KEY` and `OTEL_EXPORTER_OTLP_CLIENT_CERTIFICATE`. The collector's certificate authority is trusted through `OTEL_EXPORTER_OTLP_CERTIFICATE`.

Yes, a signal can have its own certificate. Use the per-signal variants for that, for example `OTEL_EXPORTER_OTLP_METRICS_CLIENT_KEY` for the metrics key.

One exception matters: if the session exports to the Enterprise Admin Console's collector, Claude Code disregards all of these gRPC variables, `OTEL_EXPORTER_OTLP_CERTIFICATE` included. Such sessions rely on `CLAUDE_CODE_CLIENT_CERT`, `CLAUDE_CODE_CLIENT_KEY`, the optional `CLAUDE_CODE_CLIENT_KEY_PASSPHRASE`, and `NODE_EXTRA_CA_CERTS` instead.